**Should I wipe the bucket to speed up deleting its storage destination?**

*We're retiring the S3 bucket that we use for Enterprise Frontier Safeguards on Claude Platform. I'd like to clear it out today and be done. Any catch?*

There is one: deleting objects early loses data, and Anthropic doesn't warn you. Before you delete a storage destination (Anthropic's record of your bucket) for Enterprise Frontier Safeguards, which is in beta, the `slab/` and `media/` prefixes must be empty. That applies at the top of the Amazon S3 bucket and under `safeguards-data/`.

Mostly you just wait. The bulk of those objects leave by themselves a few days after the retention period ends for the last data sent there. Delete nothing before that point.